**Worked example: counting tokens after adding a system prompt mid-conversation**

A developer runs a three-turn conversation on the Claude API with `claude-opus-5-6` and adaptive thinking. The first two requests have no `system` prompt, and each response contains a thinking block. The third request adds `"Answer briefly."` as its system prompt. That changes the content before both stored blocks, so both fail the prefix check, the test that what precedes a thinking block is unchanged since Claude produced it.

Before sending turn three, the developer counts its tokens. Counting is not exempt from the check. On the Claude API it can come back with the same 400 error that a Messages request gets, the one stating "The block is bound to a different conversation."

Token counting takes the same control as Messages. The developer sends the beta header `anthropic-beta: thinking-binding-controls-2026-08-01` with this setting:

```json
{
  "thinking": {
    "type": "adaptive",
    "block_binding": {
      "prefix_mismatch_behavior": "drop_block"
    }
  }
}
```

Now the two invalid blocks are dropped, and the total excludes their tokens. The count does not say which blocks went missing, because token counting returns no `input_transformations`.

That array comes from the Messages request. Sent with the same header and setting, turn three reports one entry per dropped block, shown here as type, path and reason:

```text
thinking_dropped messages.1.content.0 prefix_binding_mismatch
thinking_dropped messages.3.content.0 prefix_binding_mismatch
```

With adaptive thinking, `claude-opus-5-6` can skip thinking on a turn, so another run may have fewer blocks to drop.